**I model Plugins API fields as strict enums and throw on anything else. The value lists are fixed, right?**

No, they are open-ended. Every string value in the Plugins API for Claude Enterprise might gain new values at any time. That covers component types, `reach`, scan fields, a marketplace's `source`, and error codes. A parser that throws on an unlisted value could break your inventory job without any change on your side.

Treat a value you do not recognize as you would any unknown string, and keep going. In practice, give each enum a fallback case that preserves the raw text. For an unfamiliar `error.details.error_code`, handle the error the way you handle its HTTP status.